A network timeout hits a real-estate platform's cleanup script in the middle of a project delete, so the script sends the request again. Claude's Compliance API answers the second attempt with a 403, and the script logs "project still present".

That log line claims more than the response shows. For a project in the new projects experience, two refusals can come after an earlier call already deleted it: the 403 with `organization_compliance_restricted` in `error.details.error_code`, and the 403 with no error code whose message begins `Your API key can delete this kind of`. The first attempt at `DELETE /v1/compliance/apps/projects/{project_id}` may have gone through.

The script should log the state as unknown and check it separately. A 404 does not settle the question either, because the API doesn't return every project in the new projects experience.